Whenever Darnell's agent checks a fraud score, his lookup function hands back the entire database row, dozens of columns wide. The same bulky record then arrives again when the agent checks the policy.

For agents on the Claude API, the fix is to scope each tool result, the data that a tool sends back to Claude. The example agent in the Claude Cookbook's Cost Optimization guide has each tool return only a slice of the wide row. It defines a tuple of columns per tool and serializes just those keys, as in this Python pattern:

```python
import json

_FRAUD_COLS = ("siu_score", "indicators", "fraud_note")

def _slice(row, cols):
    return json.dumps({k: row.get(k, "") for k in cols})
```

The fraud tool returns three fields, while the claim and policy tools use their own tuples. A column that is missing from the row comes back as an empty string.